**Claude Code is only for programming tasks, isn't it?**

Anthropic doesn't see it that way. Its January 22, 2026 article on Agent Skills calls Claude Code "a coding agent, but also a general-purpose agent that happens to work through code." The example Anthropic gives is generating a financial report. Claude Code can call APIs to do the research, store the data in the filesystem, analyze it with Python, and synthesize insights. Every one of those steps happens through code, so the scaffolding around the agent becomes as simple as bash and a filesystem. Anthropic added a caution that general capability isn't the same as expertise.